A team picking between two technologies, such as Kafka and SQS, has one of the needs that Anthropic's Engineering plugin assigns to a single skill. The same skill covers recording a design decision along with trade-offs and consequences, reviewing a proposal for a system design, and designing a new component when requirements and constraints are the starting point. All four uses appear in the description of the `architecture` skill, which lives in the anthropics/knowledge-work-plugins repository on GitHub.